A game studio's localization agent translates dialogue files and posts status messages as it goes. For an earlier Claude model, the developer wrote a filter that trimmed cheerful self-congratulation from those messages. After switching to a newer model on the Claude API, the filter rarely finds anything to remove.

This matches how Claude's latest models communicate compared with previous ones. They are more direct and grounded, giving fact-based progress reports rather than self-celebratory updates. They also sound more conversational: slightly more fluent and colloquial, and less machine-like.

Individual models depart from the defaults, so the developer should read the prompting guide for the model in use before deleting the filter or rewriting the prompt. Claude Opus 5's user-facing responses can run long. Claude Fable 5.1 tends to write few progress updates during long tool-calling turns, and Claude Fable 5.2 sometimes writes few during long runs of tool calls.